Slack has recommended public-by-default channels since its earliest days, and its Chief Product Officer, Jaime DeLanghe, suggests keeping channels public unless there is a specific reason to gate context and knowledge. Anthropic's article on Slack's human-agent teams advises making non-sensitive projects, announcements and Q&A channels public. It notes that a private channel is a blind spot for every agent that reports on it, and that open context lets new people onboard into history instead of an empty inbox.